**Q: My uploaded lesson lists a TEKS 113 code. I assume I won't need to tell the differentiation skill which state I'm in?**

That's right. For an uploaded social studies lesson, Anthropic's `k12-lesson-differentiation` skill instructs Claude to extract the state from the standard code when one is present, and not to ask the teacher if it can be inferred that way. Its listed mappings include TEKS 113.xx to Texas, California HSS/CCSS to California, and MA Curriculum Framework to Massachusetts. The upload procedure begins with reading the file. Claude is then to confirm five things: the grade level, the subject (history, civics, geography or economics), the standard, the learning objective and the lesson structure.